**I've been chasing an intermittent 400 in Managed Agents. I confirm a subagent's tool call the moment the idle event names it, and usually it works. Surely the call exists if its ID is listed?**

The ID can be listed before the call's own event reaches you. On the primary stream (the session-level event stream) of a Claude Managed Agents (beta) session, a subagent's `session.thread_status_idle` event can arrive ahead of the `agent.tool_use`, `agent.mcp_tool_use`, or `agent.custom_tool_use` events named in its `stop_reason.event_ids`. A `user.tool_confirmation` for a call whose event hasn't arrived yet can return a 400 error. The remedy is to answer each call whose `evaluated_permission` is `ask` once that call's own event shows up on the primary stream.